**Who wrote the Claude Code ROI guide, and can I suggest changes?**

Kashyap Coimbatore Murali wrote the Claude Code ROI Measurement Guide, which is hosted in the GitHub repository anthropics/claude-code-monitoring-guide and covers measuring the return on investment (ROI) of Claude Code. Its README says that the guide "is based on real-world implementation experience." Suggestions are welcome: the README invites anyone with additional insights or improvements to create an issue or a PR (pull request). If your own Claude Code rollout taught you something that the guide lacks, either of those routes is the stated way to contribute it.